**Q: How much can the patch agents actually execute when Claude Security runs in CI? Can they write a quick script to check a fix?**

They can't. The Claude Security plugin's ci-review skill tells each patch-generator and patch-verifier agent it dispatches, in the revision round too, what the GitHub Action's job lets them run. The project's documented test command is worth one try. A refused command is not retried in another spelling or with another tool. Ad-hoc probes are excluded, which covers `python3 -c`, `pip` and a hand-written harness. The agents report what could not run and judge by reading.

Claude also holds its turn through every agent dispatched, because nothing wakes an unattended session that ends its turn.